Enabling `pause_after_compaction` guarantees a pause when compaction runs, but it does not guarantee a summary. Under threshold compaction, the beta `compact_20260112` edit of the Claude Messages API, the API pauses even if it writes nothing. The `compaction` block's `content` (`Content` in C# and Go) is then `null`, which appears as `None` in Python, `nil` in Ruby, `Optional.empty()` in Java and `""` in Go. With no summary to stand in for the history, the application should keep its original messages when it continues.